**Q: As I understand it, a schema sent to Claude is just extra prompt text, so it can be as elaborate as I like. We're about to merge a dozen form definitions into one. Any reason not to?**

That understanding is off. With Claude's structured outputs, the JSON schema in `output_config.format` is governed by schema rules, and those rules set limits on schema complexity and describe schema compilation. Check the merged schema against the complexity limits before committing to the design. The schema goes through a grammar pipeline, the same one used by strict tool use (`strict: true` on tools), and it is cached for up to 24 hours since last use. The merge also has to meet the basic requirements for a raw schema: `additionalProperties` set to `false` on every object, and no unsupported features, since those return a 400 error.